**We already connected GitHub to our Slack channel for Claude Tag. If I want scheduled follow-ups on a repo, is there a second integration to configure?**

No, there is nothing extra to set up. Scheduled follow-ups on repositories, meaning recurring checks that Claude Tag runs on a schedule you name in a Slack message, use the same GitHub connection that code approvals use. That code connection is what lets Claude check pull request and review state, and chasing code approvals requires it. To confirm the channel has it, ask `@Claude what can you access from this channel?`. If GitHub turns out to be missing, an admin can add the connection.